**Finding out how an uploaded contract was classified**

A developer at a law firm maintains an internal review dashboard. Lawyers mark their Word and PDF contracts as Confidential in Microsoft's tools, then upload some of them to claude.ai. The developer wants the dashboard to show that marking and has started drafting an integration request for the Microsoft administrators.

The Compliance API already reports it. Microsoft Purview Information Protection classifies files with sensitivity labels (MIP labels), such as Confidential. For Word, Excel, PowerPoint, and PDF files that members upload to a chat or project, the Compliance API shows the labels each file had at upload. Anthropic reads the labels out of the file itself, so nothing needs to be set up in Microsoft Purview.

The dashboard reads the `purview_sensitivity_labels` field, for example from Get file metadata for a file in a chat. Labels are in beta for Claude Enterprise organizations, and some organizations don't get them.